**Architecture choice: webhooks or the event stream for watching a workflow run**

A team using Claude Managed Agents (beta) already receives webhooks and wants to monitor workflow runs. A run is one execution of a workflow, the program an agent writes to run many agents, each in a session thread.

**What webhooks cover.** The server sends thread webhooks for a run's threads just as it does for any child thread. Run events (`workflow_run.*`) don't trigger webhooks.

**Why that isn't enough for progress.** No event or field in the API says which phase a thread works in, so counting threads can't tell you which stage a run has reached. Progress comes from the phase events, `workflow_run.phase_started` and `workflow_run.phase_ended`, which arrive on the session's event stream (the primary thread's stream) and are also returned when you list the session's events.

**What the primary stream adds.** Four thread events reach it: `session.thread_created`, `session.thread_status_running`, `session.thread_status_idle`, and `session.thread_status_terminated`. A thread's message events don't; read those on the thread's own stream.

**Keys for the monitor.** Group threads by `workflow_run_id` (`workflowRunId` in Java, `workflowRunID` in PHP, `WorkflowRunID` in C# and Go), found on the thread and on its `session.thread_created` event. Threads outside a run have `null` there. Within a run, key on `session_thread_id`, since several threads can share an `agent_name`.

**No cleanup job.** The server creates threads as the workflow needs them and archives each one no later than the run's end. Archived threads stay in the thread list as `terminated`.

**Decision.** The team follows the run on the primary stream and keeps webhooks for thread-level notifications.